**Briefing: What a Draft Protocol Asks of Participants**

*Subject: the clinical-trial-protocol skill in Anthropic's anthropics/healthcare repository, Step 2, Section 5 (Study Population)*

Several of the skill's instructions to Claude concern what participants must do or provide, and what the study team does to keep them enrolled.

**Contraception.** Section 5.1 gets two separate criteria. The first applies to women of childbearing potential (WOCBP). It defines the term, requires an effective method, names the acceptable methods, and sets the duration during the study and for a number of months afterward. The second requires males whose partner is a WOCBP to use effective contraception for a specified duration.

**Pregnancy testing.** One more criterion requires a negative test for WOCBP within a set number of hours before the first dose. The protocol specifies serum or urine.

**Consent, tissue and treatment history.** Participants must be able to understand and provide written informed consent, and they must be willing and able to comply with study procedures and follow-up; these are two criteria. Up to two further criteria, if applicable, cover tissue (archival or fresh biopsy, with processing requirements) and biomarker status such as PD-L1 expression or HER2 status. One or two criteria say whether participants must be treatment-naive or must have had specific treatments, with washout periods where earlier treatment is allowed.

**Daily life.** Section 5.3, Lifestyle Considerations, lists dietary and activity restrictions, if any. For contraception it points back to the inclusion criteria.

**The study's side.** Section 5.5 describes how participants are identified, through clinic populations, registries, advertisements or referrals, with recruitment materials subject to institutional review board (IRB) approval. Retention relies on regular communication, flexible scheduling, minimizing participant burden and reimbursement for time and travel. The target enrollment rate and enrollment period are stated there too.